Tiles, entry bundles, and checkpoints are what a client downloads from the Access Transparency transparency log (beta) through Anthropic's Compliance API. Hash tiles are the primary interface, and the proof endpoints are a convenience on top. A client that supports ECDSA note keys can compute inclusion and consistency proofs from the tiles on its own. The wire formats for all three kinds of data are public, set out in a pair of C2SP specifications: signed note (https://c2sp.org/signed-note) and tlog-tiles (https://c2sp.org/tlog-tiles).